A trainee in a Brussels office is told to add French, German and EU-level data protection news to the team's watchlist. He assumes the three will be set up the same way.

They won't be, according to the reg-feed-watcher source catalog in Anthropic's claude-for-legal regulatory-legal plugin (URLs verified as of May 2026). Each data protection authority (DPA) has its own format.

France's CNIL is listed with an RSS feed at `https://www.cnil.fr/en/rss.xml`, covering French DPA decisions, guidance and sanctions. Third-party indexes suggest the feed exists, so the catalog says to verify it before relying on it.

Germany's federal DPA, the BfDI, is an HTML page at `https://www.bfdi.bund.de/EN/Home/home_node.html`, with no public RSS located.

The EDPS, the EU-institutional DPA, is listed at `https://www.edps.europa.eu/press-publications/press-news_en` as HTML with an RSS option.